# Reading Zoom scopes by their action word

Granular OAuth scopes for the Zoom API are colon-separated strings whose second part is an action: `read`, `write`, `update` or `delete`. The reference file granular-scopes.md, in the oauth skill of the partner-built Zoom plugin in Anthropic's knowledge-work-plugins repository, lists them by endpoint. Regrouping a few of them by action shows how the words are used.

**`read`** goes with getting information. The collaborators of a Zoom Whiteboard project are fetched with `whiteboard:read:project_collaborator`. Zoom account settings are fetched with `account:read:settings:admin` or `account:read:settings:master`.

**`write`** goes with adding something. Sharing a whiteboard project to new users is `whiteboard:write:project_collaborator`. Uploading an account's virtual background files lists `account:write:virtual_background_files:master` and `account:write:virtual_background_files:admin`.

**`update`** goes with changing what exists. Project collaborators are updated with `whiteboard:update:project_collaborator`. A whiteboard's share setting is changed with `whiteboard:update:share_setting` or `whiteboard:update:share_setting:admin`. Account settings are changed with `account:update:settings:admin` or `account:update:settings:master`.

**`delete`** goes with removal. Taking a collaborator off a project is `whiteboard:delete:project_collaborator`. Deleting virtual background files lists `account:delete:virtual_background_files:master` and `account:delete:virtual_background_files:admin`.

Project collaborators are the one resource here that uses all four actions, and the reference lists each of those four scopes a second time with `:admin` appended, for example `whiteboard:delete:project_collaborator:admin`.